A new bracket comes in for quoting, and the shop has never made it. The design engineer wonders how hours could be worked out from the part's shape, and what happens if the design work is skipped.

The hours step of the `quote-build` skill in Anthropic's Claude for Manufacturing plugin reads a geometry estimate for this purpose. The estimate follows the contract in `shared/contracts/geometry-estimate.md`, and it arrives in one of two ways: from step 7 of the `rfq-to-quote` skill, or typed by the estimator.

The geometry estimate is what rung 3, the geometry-derived level of the skill's four-rung hours ladder, is built from. When it is absent there is no rung 3. The internal sheet, which the customer never sees, then says that the design step did not run and why.